**So most of my day is meetings, email, and team chat. Which Cowork connectors would help with that, and what would Claude do with them?**

Those are among the connectors most Claude Cowork users set up first. For email and calendar, connect Outlook through M365, or Gmail. Claude can then pull context out of meetings, draft follow-ups, and find past threads. For messaging, connect Slack, or Teams through M365. With that in place, Claude can search channel history and synthesize what your team has said. Note that both Outlook and Teams come in via M365 (Microsoft 365). Connectors are the links that let Claude reach into these apps, and you only need to set them up once.